Reason codes explain the `anthropic_access` events that Access Transparency adds to your Compliance API Activity Feed on Claude Platform. The presence of such an event means someone at Anthropic viewed your data. To understand the purpose of that view, take the reason given for the event and look it up in the Access Transparency reason codes.